**Worker cancellation as the early-exit path**

Worker cancellation is the way to end a per-session container ahead of time in self-hosted Claude Managed Agents (beta). The operator sends a signal, the container's entrypoint converts it into cancellation of the `EnvironmentWorker`, and the worker uploads changed memory files before the sandbox exits. A kill bypasses that teardown, so the upload never runs. Because the worker registers no signal handlers itself, the conversion has to be wired into the entrypoint.